Who or what carries out a SOX control, and on what data, decides how it is labeled. When a system enforces it without manual intervention, the label is automated. When personnel perform it using judgment, it is manual. When it is manual but relies on data that a system generates, it is IT-dependent manual. This three-way distinction is the one used by sox-testing, a skill in Anthropic's Finance & Accounting plugin.